If the Claude API answers with a `400` when you try to delete an end customer's user profile, one cause is an unarchived workspace that still has the profile attached. The refusal lasts until all such workspaces are archived. You can do the archiving in the Claude Console, or with admin access you can do it through the Admin API, and then send `DELETE /v1/user_profiles/{id}` again.